The hours ladder in the quote-build skill of Claude for Manufacturing, described in `reference/hours-ladder.md`, sets where machine hours come from for each operation, best available first. Rung 1 is a cited routing for this part and revision. Rung 2 is closed-job actuals not flagged `probable_standard`. Rung 3 is geometry-derived hours from the confirmed estimate, using the CAM path where Autodesk Fusion and plant cutting data exist and the feature path always. Rung 4 is first principles, naming what would firm it up. A routing for another revision is superseded: Claude shows it as such and never prices from it.